**`IZoomVideoSDK` lifecycle methods (Zoom Video SDK for Linux)**

`IZoomVideoSDK` is the main interface of the Zoom Video SDK for Linux, a C++ SDK. The Linux API reference in the video-sdk skill of the partner-built Zoom plugin (in Anthropic's knowledge-work-plugins repository) describes it as the main singleton object for session creation, callbacks and features. Two of its methods cover lifecycle: `initialize`, which takes a `ZoomVideoSDKInitParams` struct by reference, and `cleanup`, which takes no arguments. Each returns a `ZoomVideoSDKErrors` value.

```cpp
// Lifecycle
virtual ZoomVideoSDKErrors initialize(ZoomVideoSDKInitParams& params) = 0;
virtual ZoomVideoSDKErrors cleanup() = 0;
```